Three parts of a music-licensing backend follow the same rights-research agent: an activity feed, a notifier and an archive writer. Each has its own reconnect code, and each has different bugs. The developer wants one Python function that returns an ordered, repeat-free sequence of events.

Since the Claude Managed Agents (beta) event stream replays nothing, that function has to combine it with the session's history. A generator does so:

```python
def connect_with_consolidation(client, session_id):
    stream = client.beta.sessions.events.stream(session_id=session_id)
    history = client.beta.sessions.events.list(session_id=session_id)
    seen = set()
    for ev in history:
        if not ev.processed_at:
            continue
        seen.add(ev.id)
        yield ev
    for ev in stream:
        if ev.id not in seen:
            seen.add(ev.id)
            yield ev
```

The stream opens before the history fetch so the two overlap, and `seen` removes duplicates. Events without `processed_at` are still queued and arrive later on the stream. Call the generator on every connect and reconnect.